**Using the wait for Legacy ZDR productively**

*The portal is copying ZDR to the employee org we just created. I'd like to add our customer-managed key and configure EFS in the meantime. And how do I know when it's finished?*

Hold both. Until Legacy zero data retention (Legacy ZDR) is on in the new internal organization, three actions there stop the copy: setting up Enterprise Frontier Safeguards (EFS, in beta), setting up a customer-managed key, and turning off Anthropic Human Review.

To check progress, switch to that organization in the Claude Console and reload https://platform.claude.com/data-controls/retention. The copy is done when **Policy for new workspaces** reads **Legacy ZDR** in place of **Anthropic managed**. Requests sent before then are retained. If the label never changes, ask your Anthropic account team.